`zoom-general` is the cross-product reference skill in the partner-built Zoom plugin, a Claude plugin for planning, building and debugging Zoom integrations that lives in Anthropic's knowledge-work-plugins GitHub repository. The skill includes a table titled "Common Use Cases". Each row names a Zoom integration scenario, describes it in one line, and lists the plugin skills needed to build it. The scenario name also links to a use-case or reference file, such as `use-cases/meeting-automation.md` for Meeting Automation.